A platform engineer at a shipping port runs agents whose compromise could halt operations. Colleagues sometimes log in and tweak a live agent by hand, and she wants to end that practice and confirm that what starts up is what was approved.

The Advanced tier for configuration integrity in Anthropic's guide "Zero Trust for AI agents" is immutable infrastructure with attestation. Agents are deployed as immutable images, meaning images that are not changed once deployed. Image integrity is verified through attestation before execution. Running agents are replaced rather than modified, so her colleagues would deploy a new image instead of editing a live agent.

The guide intends Advanced for environments such as those where a breach carries severe operational or financial consequences. It builds on the lower tiers, which call for version-controlled configurations and then cryptographically signed configurations verified before deployment.